The address `mcp.windsor.ai` is where the Windsor.ai for Finance plugin for Claude makes its connection. That plugin reports on payments, subscriptions and accounting from services such as Stripe and QuickBooks, and the included component that connects to this address is listed as Windsor Finance.